**I assumed an allow rule was final in Claude Code. Why does auto mode still hold up some writes and deletes I allowed?**

Allow rules have limits. In auto mode, a write to a protected path (a location for which each permission mode has its own write rule) goes to the classifier, the model that reviews actions in your place, even when an allow rule matches. No allow rule approves recognized `rm` and `rmdir` critical-path removals.

Symlinks add two cases where you decide instead. When the protected path is the file that a symlinked settings file points to, the write can prompt you. And when Claude requests a path that isn't protected but the symlink check resolves it to a protected path, you get a prompt.